The owner of a bike repair shop, Dev, feels buried in customer messages and is ready to set up an AI helper tonight. Asked what people actually write to him about, he can only guess.

Claude Academy's AI Fluency for Small Businesses course teaches that building an AI automation starts with Problem Awareness. The term means analyzing the business's actual workload with two questions: what are customers asking, and what patterns repeat? For Dev, that means reading back through the shop's real messages before building anything and noting which questions keep returning. He might find that opening hours and service offerings come up daily while unusual repair disputes are rare. With those patterns in front of him, he can move on to deciding which tasks AI should take and which stay with him.